**Q: We run an unusual in-house stack. I believe we're allowed to fork the Code Modernization plugin and rewrite its prompts. Correct?**

Correct. Anthropic's Code Modernization plugin for Claude Code, published as `code-modernization` in the `claude-plugins-official` marketplace, is licensed under Apache 2.0, with the terms in its `LICENSE` file. Its commands, agents and workflows are written in markdown and JavaScript, and the plugin's README says to fork them to change the prompts or the steps for your stack. So both kinds of change are covered: you can reword what the prompts ask for, and you can alter the steps that the plugin runs.